**A teammate's Go tool has no schema anywhere. How does Claude know its arguments?**

*I'm reviewing a pull request that defines a Claude API tool with only a struct and a function. Is something missing?*

Nothing is missing if the code uses the Go SDK's tool runner, `BetaToolRunner`, which is in beta. The runner automates the tool use loop, and it generates each tool's input schema automatically from the `jsonschema` tags on a Go struct:

```go
type GetWeatherInput struct {
    City string `json:"city" jsonschema:"required,description=The city name"`
}
```

Here the tag marks `city` as required and gives it a description. A handler that takes a `GetWeatherInput` is passed, along with the tool's name and description, to `toolrunner.NewBetaToolFromJSONSchema`. In your review, read the struct tags, since they are where the schema comes from.